**Q: What kinds of agents has Bluenote built on Claude?**

Bluenote, a company that serves life sciences organizations, built three types of specialized agents using Claude, according to Anthropic's case study. The first type is document processing agents, which extract key information from scientific documents. The second is technical documentation agents, which create regulatory documents with proper citations. The third is multi-step workflow agents, which automate complex processes from start to finish.